To view the trace of a Claude Managed Agents session, build a link from two values: the workspace and the session ID. An API key in the Default workspace uses the literal word `default` for the first value, and a key in any other workspace uses that workspace's ID instead. This Ruby snippet, where `session` came from `client.beta.sessions.create` (beta namespace), prints the trace URL on `platform.claude.com`.

```ruby
workspace = "default" # your workspace ID if the key is not in the Default workspace
puts "https://platform.claude.com/workspaces/#{workspace}/agents/sessions/#{session.id}"
```